To install extra analysis tools for her agent, a data scientist named Ifeoma switched the container image to the administrator account and left it that way. Now no sandbox will start.

She edited the Dockerfile of the `openshell/` self-hosted sandbox demo in anthropics/claude-quickstarts. NVIDIA OpenShell refuses to run a workload as root, so an image that declares `USER root` makes `sandbox create` fail:

```
IdentityResolutionFailed: descriptor error: workload identity must not contain UID or GID zero
```

The simplest repair is to keep the line that the demo's Dockerfile ships with:

```dockerfile
USER sandbox
```

Ifeoma can pick a different non-root user, on one condition: that user must own `/workspace`, the session's working directory. OpenShell never chowns `/workspace`, so it will not change the directory's owner to match the user she chooses.